**Watching calls to connected services**

Fatima runs an agent, written with the TypeScript Claude Agent SDK, that reaches several outside services through MCP, an open standard. While debugging, she wants a record of each call to those services. Her hand-kept list of tool names falls behind whenever a teammate adds another connection.

A regex matcher on a hook solves this. A hook is a callback the SDK runs on an agent event, and its matcher is the pattern tested against the tool name. The matcher can be a regular expression: `^mcp__` triggers the hook for any MCP tool whose name starts with `mcp__`.

```typescript
const options = {
  hooks: {
    PreToolUse: [
      { matcher: "^mcp__", hooks: [mcpAuditHook] }
    ]
  }
};
```

`PreToolUse` fires before the tool call, and `mcpAuditHook` is a placeholder for the logging callback Fatima writes. The Python equivalent is `HookMatcher(matcher="^mcp__", hooks=[mcp_audit_hook])`.